**`/plugin` and `claude plugin list`: notes about ignored `plugin.json` fields**

Both `/plugin`, inside a Claude Code session, and the `claude plugin list` command show a note when a malformed field in a plugin's `plugin.json` is ignored. `author` and `homepage` are examples of such fields. Claude Code 2.1.326 added the note on November 16, 2026.

```
claude plugin list
```